# Forum answer: "My saved advice notes are empty between turns"

> My Python chatbot runs on `claude-haiku-5-5` with the Claude API advisor tool (beta, `betas=["advisor-tool-2026-03-01"]`). After each turn I copy the advice's `.text` into my own notes and feed that into the next turn. For new conversations I switched the tool's `model` from `claude-opus-4-8` to `claude-opus-5-6`, and now the notes are blank.

Your executor (the request's `model`) accepts both advisors, so the pairing is fine. The payload changed. Claude Opus 4.8 advises in plaintext, while Claude Opus 5.6 puts its advice under `encrypted_content`, and an unconditional `.text` read gets nothing. That field can be replayed but never read.

Stop copying advice by hand. Append the whole `response.content`, and check the type of the inner `content`, since the outer block is `advisor_tool_result` in every case:

```python
messages.append({"role": "assistant", "content": response.content})

for block in response.content:
    if block.type == "advisor_tool_result":
        payload = block.content
        if payload.type == "advisor_result":
            notes.append(payload.text)
        elif payload.type == "advisor_redacted_result":
            notes.append("(encrypted advice, replayed through messages)")
        elif payload.type == "advisor_tool_result_error":
            notes.append(f"(no advice: {payload.error_code})")
```

If you want readable notes again, start new conversations with `claude-opus-4-8`. That option depends on the executor. A plaintext advisor such as `claude-opus-4-8` works only under `claude-haiku-4-5`, `claude-haiku-5-5`, `claude-sonnet-4-6`, `claude-sonnet-5`, `claude-opus-4-6`, `claude-opus-4-7` or `claude-opus-4-8`. Should you later move the executor to `claude-sonnet-5-5`, `claude-sonnet-5-6`, `claude-opus-5`, `claude-opus-5-5`, `claude-opus-5-6` or a Fable or Mythos model, every advisor it accepts encrypts, and successful advice will always be `advisor_redacted_result`.